An inventory job at a franchise of tutoring centers reports exactly 20 Amazon S3 buckets connected to Claude, yet the developer knows the organization registered more. The missing ones are all older.

The job reads only the first page. For customer-owned storage with Enterprise Frontier Safeguards (EFS, in beta), this Admin API endpoint lists an organization's Amazon S3 buckets:

```
GET /v1/organizations/external_storage
```

Results are ordered newest first, and a page holds 20 by default, which is why the oldest buckets dropped out. Passing `?limit=` raises the page size to as many as 1,000:

```
GET /v1/organizations/external_storage?limit=1000
```

To continue to the following page, the job takes the `next_page` value from the response and sends it as `?page=`. The requests use the same credentials as those for setting up customer-owned storage.